**Q: Commands to run the Text-to-SQL cookbook's Promptfoo eval?**

For the Text-to-SQL with Claude cookbook in Anthropic's claude-cookbooks GitHub repository, start by setting the `ANTHROPIC_API_KEY` environment variable, or the other keys required by the providers you selected:

```
export ANTHROPIC_API_KEY=YOUR_API_KEY
```

Next, `cd` into the cookbook's `evaluation` directory and run:

```
npx promptfoo@latest eval -c promptfooconfig.yaml --output ../data/results.csv
```

That command uses the `promptfooconfig.yaml` file already in the directory and sends the results to `../data/results.csv`. Promptfoo needs node.js and npm installed first. The cookbook also warns that the full suite may require higher than normal rate limits and suggests considering only a subset of the tests.